**Q: My shell aliases `claude` to always include `--dangerously-skip-permissions`. Will `claude daemon status` still work, given the flag lands in front of `daemon`?**

Yes. Claude Code runs the `daemon` subcommand, which manages the background-session supervisor, when the line has the form `claude --dangerously-skip-permissions daemon <subcommand>`. That makes an alias like yours workable:

```bash
claude --dangerously-skip-permissions daemon status
```

The routing is narrow. Only two leading flags get this treatment: `--dangerously-skip-permissions` and `--allow-dangerously-skip-permissions`. If any other flag sits ahead of `daemon`, the subcommand doesn't run, so an alias that adds a different flag won't work for daemon commands.